**My scoring loop divides by both vector lengths on every comparison. With Voyage AI embeddings, can I drop that?**

You can. That division is what separates cosine similarity from a plain dot product, and Voyage AI embeddings are already normalized to length 1. The two measures are therefore equivalent, and the dot product is faster to compute. In Python with NumPy:

```python
import numpy as np
import voyageai

vo = voyageai.Client()
documents = ["Rivers provide water.", "Plants make glucose from light."]

doc_embds = vo.embed(documents, model="voyage-4", input_type="document").embeddings
query_embd = vo.embed(["What do plants produce?"], model="voyage-4", input_type="query").embeddings[0]

similarities = np.dot(doc_embds, query_embd)
print(documents[np.argmax(similarities)])
```

Euclidean distance is a valid third option, and it orders results exactly as cosine similarity does. If you truncate stored Matryoshka vectors to fewer dimensions, normalize them again first.